**List Slack Workspaces and Slack Enterprise Grid**

List Slack Workspaces, the beta Claude API endpoint for Claude Tag at `GET /v1/organizations/claude_tag/slack_workspaces`, has a specific rule for Slack Enterprise Grid. If the organization has connected a Grid, a workspace belonging to that Grid returns HTTP 404 until the workspace itself is set up. Having the Grid connected is therefore not enough for the endpoint to return that workspace's record.